Dmitri maintains a typed internal library at a fintech startup and needs a data structure for the reply that comes back after testing an encryption key registered with Anthropic. He had been dumping the reply into an untyped map and guessing at its keys.

The Claude API's Validate External Key endpoint, which tests an external key config against the customer's KMS (key management service), returns a response with three fields:

- `type` is always `"external_key_validation"`.
- `status` is either `"failure"` or `"success"`.
- `error` is a string with the error message when `status` is `failure`, and null otherwise.

An example of a failed check:

```json
{
  "error": "error",
  "status": "failure",
  "type": "external_key_validation"
}
```

Dmitri models `status` as a two-value enum and `error` as a nullable string, since a successful check leaves it null.